**Routing gateway inference to Claude Platform on AWS**

To send developers' model requests from a Claude apps gateway to Claude Platform on AWS, add an upstream with an AWS region, a workspace ID and credentials.

```yaml
upstreams:
  - provider: anthropicAws
    region: us-east-1
    workspace_id: wrkspc_...
    auth:
      api_key: ${ANTHROPIC_AWS_API_KEY}
```

The key in this example travels in the `x-api-key` header. Check the gateway version first, because releases before Claude Code v2.1.198 fail at boot on this configuration: they don't accept the `anthropicAws` provider.